**Q: Found Disable on my Claude OpenTelemetry destination, but where's Delete? Also, any traps when editing one?**

**Delete** is in the **More actions** menu. Open the destination (the OTLP endpoint that receives Claude API spans) from platform.claude.com/settings/opentelemetry while the **Workspace** filter shows **All**. On its page you can change settings and click **Save**, or click **Disable** or **Enable**. After you disable or delete it, deliveries stop within about a minute, not instantly.

The trap is changing the host in **OTLP endpoint URL**. You then have to enter the header values again. If a **Traces endpoint URL** is set, give it the same new host or clear it. In a Claude Console organization, the admin role can change destinations and the developer role can view them.